**Honestly unsure how to phrase the user message for these document Skills. Is there a parameter for slide count or page length, or some special syntax?**

Write an ordinary task description and state the size or content you want in the sentence itself. Anthropic's examples for pre-built Agent Skills on the Claude Messages API, all run on `claude-opus-5-6`, do exactly that:

- `pptx`: "Create a presentation about renewable energy with 5 slides"
- `docx`: "Write a 2-page report on the benefits of renewable energy"
- `xlsx`: "Create a quarterly sales tracking spreadsheet with sample data"

The first names a slide count, the second a page length, and the third the kind of content. The structured settings live elsewhere in the request: the Skill goes in `container.skills`, and the required code execution tool goes in `tools`.